**"Training data cutoff" and "reliable knowledge cutoff" both appear for Claude Fable 5. Are they different dates? Also, can I send it charts?**

For Claude Fable 5 they coincide: both are January 2026. The reliable knowledge cutoff is the date through which the model's knowledge is most extensive and reliable, so January 2026 is the boundary to keep in mind when you ask Fable 5 about recent topics. Its June 9, 2026 release date is later than either cutoff.

Charts are fine when you supply them as images. Claude Fable 5 accepts text and images as input, and its output is text, so it can write about a chart you send but its reply will come back as text.